A developer at a property management company sees Zoom refuse two different requests in one afternoon, one with status 401 and one with status 403. She is tempted to treat both as the same login problem and apply one fix.

The common-fixes table in the partner-built Zoom plugin for Claude (anthropics/knowledge-work-plugins) treats these Zoom REST API errors separately. For 401 Unauthorized, the thing to check is token expiry, and the fix is to refresh the access token. For 403 Forbidden, the thing to check is scopes, the permissions set for the app, and the fix is to add the required scopes in the app config. The distinction follows the plugin's status descriptions: 401 means authentication failed, while 403 means permission was denied. So she refreshes the token for the first request and opens the app's configuration to add scopes for the second.